A mid-conversation system message delivers new instructions to Claude inside an ongoing conversation while keeping the prompt cache. Editing the system prompt invalidates the cache for everything after the edit. Anthropic measured both forms on Claude Fable 5.1, Claude Opus 5.5 and Claude Sonnet 5.5, using a cached conversation of about 100,000 tokens. The system prompt edit cost about 25 to 50 times as much as the identical text sent as a message: up to $1.26 USD against up to $0.026 USD. Model support varies, so check it before relying on this form.